**`server/discover` in MCP**

`server/discover` is a mandatory RPC (remote procedure call) in Model Context Protocol (MCP) version `2026-07-28`. A single request to it returns three things: the protocol versions the server supports, the server's capabilities, and the server's identity. Clients that want to select a protocol version up front can call it, although making the call is optional for them.